# How to send requests from an MCP client under revision 2026-07-28

These steps apply to a Model Context Protocol (MCP) client that implements specification revision 2026-07-28.

1. **Skip the handshake.** This revision removed `initialize` and `notifications/initialized` (SEP-2575), so no opening exchange has to finish before the first real request.

2. **Call `server/discover` if you want to pick a version up front.** The revision added this RPC, and every server MUST implement it to advertise the protocol versions it supports, its capabilities and its identity. For the client the call is optional: it MAY be made before any other request. On the STDIO transport, a client may also use it as a backward-compatibility probe.

3. **Fill in `_meta` on every request.** Put the protocol version under `io.modelcontextprotocol/protocolVersion` and the client capabilities under `io.modelcontextprotocol/clientCapabilities`. MCP is stateless in this revision, so each request carries both.

4. **Identify the client.** Each request SHOULD include `io.modelcontextprotocol/clientInfo`. In the other direction, look for `io.modelcontextprotocol/serverInfo` in the `_meta` of a result, where servers SHOULD identify themselves.

5. **Handle a version mismatch.** It comes back as `UnsupportedProtocolVersionError`.

6. **Read `resultType` on each result.** The field became required in this revision (SEP-2322). The value `"complete"` marks an ordinary result. The value `"input_required"` marks an interim result of a multi round-trip request, in which the server asks for more information before it can process the request.

7. **Allow for older servers.** A server on an earlier protocol revision may leave `resultType` out, and the client MUST treat such a result as `"complete"`.